The work-product header on outputs from the Regulatory Counsel plugin (`regulatory-legal` in Anthropic's claude-for-legal repository) depends on who the user is. To set that up, Claude merges into the config's `## Outputs` section, which is already present. It also writes `## Who's using this` and `## Available integrations`, and all three sit directly after the config's first section, as the template lays out. These instructions come from the `/regulatory-legal:cold-start-interview` skill.